**A model list that can't move to the new gateway**

Samuel is moving his team's Claude Desktop deployment to a Claude apps gateway. His old configuration listed each model with settings for how it should be treated and whether to prefer the large context window, and he plans to paste that list into the gateway's policy.

That approach doesn't work. A Claude apps gateway doesn't accept `inferenceModels` in its policy's `desktop` block. As a result, two per-model settings can't be set on a model there:

- `behavesAs`, used when mapping an unrecognized model ID to a Claude model.
- `prefer1m`, which produces a single model picker entry for which sessions assume a 1M-token window.

For larger context windows on a Claude apps gateway, Samuel should follow Anthropic's guidance titled "Extended context in Claude Desktop" instead.